**Q: Do I need to write a cleanup job to purge old Sealed Safety Data from the EFS bucket in Google Cloud Storage?**

The bucket handles expiry itself. In Enterprise Frontier Safeguards (EFS, in beta) customer-owned storage, Sealed Safety Data is what a workspace keeps in a bucket in your own cloud account, and on Google Cloud Storage that bucket carries its own lifecycle rules.

Those rules work in two stages. First, each object of Sealed Safety Data is deleted after it's 28 days old. Then it's permanently removed at least a day later. The one-day gap is a minimum, so don't assume that the final removal lands exactly 24 hours after the deletion.